An assistant corporate secretary is verifying a table of loan agreements, each around ninety pages long. A citation as vague as "in the middle of the agreement" would cost him an hour per row.

The tabular-review skill, part of the corporate-legal plugin in Anthropic's claude-for-legal repository, sets a standard for the `location` field that accompanies each cell's quote. It must be a section number, heading or page reference that the reviewer can navigate to. The test is whether it is specific enough for the normalization pass to re-open the document and re-read the same span. That pass is Step 4 of the workflow, which spot-checks stored quotes against the original text at the cited place. A sub-agent has to meet this requirement before returning a cell with `state: answered`, and the same reference lets him go to the clause.